The `baseline` variant in Anthropic's single-agent-loop-kit skill is the unchanged system run on the eval, with two or three reps (repeat runs) per task. The skill asks for more than one because a single rep cannot tell how much the score moves by chance. Next to the results, Claude keeps a record of how the run was made: model, commit, arguments, and start and end time. Results folders outlive the session that made them, which is the reason for the record.